**SEP-1613's advice on validator libraries**

SEP-1613, created 2025-10-06 and holding Final status, makes JSON Schema 2020-12 the default dialect for schemas embedded in Model Context Protocol (MCP) messages. Within its security discussion it gives implementers one recommendation: use well-maintained JSON Schema validator libraries and keep them updated. The proposal treats this as the same care owed to any dependency, and it names no particular library.